**What is Vercel's eve?**

The name eve refers to a framework for building agents. Andrew Qu, Vercel's Chief of Software, told Anthropic in a Q&A that Vercel was releasing it, and that it was based on everything the company had learned from building agents at Vercel and shipping those experiences itself. Skills, the packaged knowledge format that Anthropic published as an open spec, are one of eve's core pieces, he said. Qu brought the framework up when asked whether teams were starting to build whole agents out of skills. He also built skills.sh, the registry where developers discover and install agent skills.